**Showing where loan covenants break under stress**

To see how much room a borrower has under its covenants, an underwriter can flex the model and watch the results. Moving revenue up and down 5% and an assumption up and down 100 basis points yields a covenant cushion view. Cutting revenue 10% and gross margin 200bp with operating expenses flat yields a downside scenario, placed in a new tab, that marks the covenant breaks. Claude for Excel builds both in the open workbook. Sign-off on the base case should come before the downside work.